`anthropic-version` belongs on every Claude Platform Compliance API request, set to an available API version. Two 400 `invalid_request_error` messages relate to it. The first is for an omitted header and comes only from some endpoints, such as the Security posture endpoint:

```text
anthropic-version: header is required
```

The second is for an empty or unavailable value. Every endpoint returns it, repeating the value sent:

```text
anthropic-version: "2026-10" is not a valid version
```